After an interrupt, a client of the Claude Managed Agents beta cannot count on status events to show that a workflow run paused or resumed, since either event might not be sent. A pause at the session's budget behaves differently: the pause is reported, and so is the later resume. The event for the pause is `workflow_run.status_idle`; the one repeated on resume is `workflow_run.status_running`. Both reach the session's stream when dynamic workflows are on for the agent.